**What is "Advancing Claude for Financial Services" on claude.com? A product, a report?**

It's neither of those. "Advancing Claude for Financial Services" is a webinar hosted on claude.com and offered on demand. Its subject is how leading financial services institutions are transforming their operations with Claude, Anthropic's AI model. The webinar page calls it an "exclusive look" at that work. Alongside demonstrations of Claude, viewers hear directly from financial services industry leaders, who describe how they are driving AI transformation at scale. The featured speakers come from financial firms and from Anthropic itself, including Nicholas Lin, Anthropic's Head of Product for Financial Services.